Lighting cues for a touring theater company live in text files on a backstage laptop. The developer of the crew's assistant app could not work out how Claude would ever reach that laptop's disk to retime a cue.

It doesn't have to. The text editor tool on the Claude API (`"type": "text_editor_20250728"`, `"name": "str_replace_based_edit_tool"`) is client-side, which means it runs in the developer's environment. Claude never operates on the file system itself. Instead, the Messages API response contains a `tool_use` content block, a structured request that carries a command, and the app carries it out.

The app on the laptop therefore needs handlers for four commands: `view` reads a file or lists a directory, `str_replace` swaps old text for new text, `create` makes a file, and `insert` adds text at a line number. Each result returns to Claude in a `user` message containing a `tool_result` content block.